**Change plan: three revisions to a Java method that streams book suggestions from Claude**

A reading-list service streams replies from the Claude Messages API through the Anthropic Java SDK. It currently prints the text deltas and glues them into one string. The team has planned three changes and considered, then dropped, a fourth.

*Revision 1: report why the reply ended.* The team wants the stop reason and the token usage of each response. The string-gluing code goes away. Every event is handed to a `MessageAccumulator` with `.peek(accumulator::accumulate)`, and the accumulator builds the final `Message` with its content, tool calls, stop reason and usage.

*Revision 2: return a typed list.* The service moves to structured output, described by its class `BookList`. The accumulator has a getter for each kind of result:

```java
accumulator.message();               // the Message
accumulator.message(BookList.class); // the typed message, for structured output
```

*Revision 3: try the beta client.* If the request moves from `client.messages()` to `client.beta().messages()`, the accumulator class changes with it. `BetaMessageAccumulator` is the one for the beta client, while `MessageAccumulator` stays with the code that calls `client.messages()`.

*Dropped: stop after the first few titles.* One proposal was to quit reading once three books had been shown on screen and then log the usage anyway. That cannot work with `accumulator.message()`, which throws when the stream has not been read all the way through. A method that needs the final `Message` has to consume every event first, so the service limits what it displays and keeps reading until the stream ends.